**Q: My understanding is that Zoom splits managed Cisco/Polycom rooms into a scope for lookups and a scope for changes, and that room templates follow the same split. Correct?**

Yes. The classic OAuth scopes reference in the Zoom plugin (anthropics/knowledge-work-plugins) lists two admin scopes for this in the Conference Room Connector (CRC) group. `crc_rooms:read:admin` views all managed Cisco and Polycom rooms information through four APIs: Get a Managed Room, List Managed Rooms, Get a Room Template and List Room Templates.

`crc_rooms:write:admin` is associated with the six APIs that make changes: Create a Managed Room, Update a Managed Room, Delete a managed room, Create a Room Template, Update a Room Template and Delete a room template.